Cleaning up after an experiment with Claude Managed Agents (beta) raises a question: when can the environment itself be removed? The condition is that no session refers to it. A session created with the environment's ID counts as a reference, and while one exists the deletion is not possible. Once none exists, Java code that uses the Anthropic SDK removes the environment with `client.beta().environments().delete(...)`.

```java
client.beta().environments().delete(environment.id());
```